Limiting web_fetch to URLs from a chosen set of custom tools takes a list of at least 1 and at most 128 differently named entries when a Claude Managed Agents agent is configured through the Anthropic Terraform provider. Allowing no custom tool's results at all is written as "none", since a list with zero entries is rejected. The `anthropic_beta_agent` resource keeps this allow list at `web_fetch.url_sources.client_tool_results.only.tools`. The "none" form, used in place of an empty list, looks like this:

```terraform
client_tool_results = { none = {} }
```